**Q: Can one key both pull our cost reports and send prompts to Claude? I'd rather store a single secret.**

An Admin API key won't cover both jobs, because it can't call Claude at all. Claude Platform splits API keys into two kinds, each named for its main job:

- A **Developer API key** works with the APIs that call Claude, such as Messages, Files, and Managed Agents.
- An **Admin API key** works with the APIs that manage and report on an organization, such as the Admin API and the Compliance API.

Plan on two secrets. The part of your service that sends messages uses a Developer API key, and the part that reports on the organization uses an admin credential.